**Extra CEL conditions on Claude Tag allow and block entries**

Some domain entries in a Claude Tag Bundle carry a further test on the request, beyond their hosts, ports, methods and path patterns. That test is expressed in Common Expression Language (CEL). You can read it through the Claude Tag API, which is in beta for Claude Enterprise organizations, but the API offers no way to set it. An entry without one returns `null` (`None` in the Python SDK, `""` in the Go SDK). The response field to check is `match.condition`.